Repository access is a condition on some shared Claude Code cloud session links: the recipient's connected GitHub account must be able to read the session's private repositories. It applies to cloud sessions shared on Enterprise and Team plans, and on Max, Ultra, and Pro plans when **Require repository access to view your shared sessions** is turned on. When the recipient's GitHub account can't read the repository, the link doesn't open for them until they connect an account that can.